**Errors after a Linked billing unlink: `user_profile_billing_not_authorized` and `401 authentication_error`**

Both errors can appear on the Claude API once a Linked billing (beta) connection has ended, provided the app still exists and no new connection replaced the old one. Requests billed to that customer typically start failing with `user_profile_billing_not_authorized` within about 10 seconds. A request that carries the ended connection's access token can get `401 authentication_error` instead. On the developer's User profiles page, the customer's profile shows **Unlinked**, and that same profile can be used to link the customer again.